**Our agent loop on the Claude API handles `end_turn`, `tool_use` and `max_tokens`. A teammate says that covers everything, even with server tools. True?**

It misses at least one case. With server tools such as web search in the request, the Claude API might return the stop reason `pause_turn`. Your loop should recognize that value and keep going: take the paused response and pass it back as-is in a subsequent request, and the conversation continues from there. Leave the paused content unedited when you resend it. Note how this differs from `max_tokens` during tool use, where you retry with a higher `max_tokens` value, and from `tool_use`, where your own code runs a client tool and returns a `tool_result`.